**How to prepare an audience test and its ad creative with X Ads - Automations.app**

X Ads - Automations.app is a Claude marketplace plugin of read-only skills for X Ads (Twitter Ads). These steps combine the instructions in two of its skills, x-ads-audience-review and x-ads-creative-brief.

**Targeting, from x-ads-audience-review**

1. Define a baseline, the reference that a test is compared against.
2. Test one targeting lever at a time. A test that changes keywords, for instance, leaves the other levers as they were.
3. Use X keywords as signals. The skill warns against handling them as Google Search query match types.
4. Treat follower look-alikes as similar audiences. According to the skill, they are not guaranteed followers.

**Creative, from x-ads-creative-brief**

5. Supply the material for Claude to work from, because the skill draws on provided sources.
6. Have Claude extract four elements from that material: a supported benefit, a proof point, an action and the offer terms.
7. Draft three hooks that are distinct from one another. Each hook gets one CTA, or call to action.
8. For video ads, include sound-off captions, which let the message be read with the audio muted.

After these steps, the advertiser has a defined baseline, a single targeting lever chosen for the test, and three hooks with one CTA apiece.